**Architecture decision record: controlling reasoning spend in a ticket-triage agent (Claude API)**

**Context.** The agent returns long answers and reasons at length before them, and a move to another Claude model is planned. One proposal was to disable `thinking`, the request setting that configures the model's reasoning, on every call.

**Decision 1: no `thinking` change ships without a per-model check.** A disabled or budgeted `thinking` configuration draws a 400 error from some current Claude models. The target model's rules are read first, and reasoning is shortened through the effort parameter (`output_config.effort`) instead.

**Decision 2: each goal gets its own control.**

| Goal | Control |
|---|---|
| Shorter visible answer | Prompt that states the exact output shape, ideally with an example |
| Shorter reasoning | Effort |
| Early exit when the agent cannot proceed | Stop sequence |
| Backstop only | `max_tokens` |

**Decision 3: `max_tokens` follows the model's documentation.** The engineer reads the target model's section of the Effort parameter page. A value recommended there wins. Otherwise this agentic workload uses 64,000, which is also the published starting point for `xhigh` and `max` effort.

**Consequences.** If the target model turns out to be one on which thinking is always on, effort becomes the main control over thinking spend. Any triage step that runs without thinking today may then bill more output tokens than before, so the migration estimate needs room for that. Lowering effort trades capability for cost, so each level is tested against the evaluation set before it is adopted.